Live change detection is how Claude Code notices skill edits without a restart. It watches skill directories for file changes, except in bare mode. Add, edit, or remove a skill under `~/.claude/skills/`, the project's `.claude/skills/`, or a `.claude/skills/` inside an `--add-dir` directory, and Claude Code picks up the change within the current session. Should a new skill fail to appear, run:

```
/reload-skills
```